The portfolio-platform read in the alts-brief skill (Anthropic's Claude for Financial Advisors plugin) is time-bounded in parts, each with its own window. Balances, the IPS (investment policy statement) target and household AUM (assets under management) are the latest the platform reports. Private-fund cash movements cover the lookback window, by default since the last brief or the trailing 12 months for a first one, ending at the advisor's cutoff date if one was given. Upcoming capital activity includes every future-dated call the platform returns and is never cut to the lookback.